**Which scopes should our three automation keys get? One browses plugin marketplaces, one validates them, one changes their defaults.**

All three are Enterprise Admin API keys for the Plugins API, which is available to Claude Enterprise organizations only.

- **Browsing:** listing marketplaces or retrieving one requires `read:plugins`.
- **Validating:** `validate_repository` and `validate_archive` accept either `read:plugins` or `write:plugins`. They are `POST` requests, yet the read scope is enough. A key holding only `read:org_audit` or `read:compliance_org_data` cannot call them.
- **Changing defaults:** setting a marketplace's default installation setting requires `write:plugins`.

Since `read:plugins` covers both browsing and validating, those two jobs can carry the same scope, and only the job that changes defaults needs write access.